**Q: Which figures in the S&P Global earnings preview show the company's own financial trends?**

Figures 1-4 do, and all four are sourced to S&P Capital IQ. In the earnings-preview-beta template, from the S&P Global plugin in anthropics/financial-services, Figure 1 is a chart of Quarterly Revenue & Diluted EPS. Figure 2 charts Margin Trends, showing gross and operating margin as percentages. Figure 3 is Revenue Growth y/y (%), the year-over-year growth rate. Figure 4, Business Segment Revenue, is a table rather than a chart: for each segment it gives latest-quarter revenue in $M, % of total and y/y change. The four figures open the part headed "Financial & Competitive Analysis".